**Q: We had Claude Opus 4.8 configured as the advisor. After moving the main model to Claude Sonnet 5.5, requests 400. Isn't any Opus fine as an advisor?**

No, some pairings are rejected. When Claude Sonnet 5.5 is the executor (the model running the request), the Claude API returns a 400 if the advisor tool's `model` field names any of these:

- Claude Opus 4.8
- Claude Opus 4.7
- Claude Opus 4.6
- Claude Sonnet 5
- Sonnet 4.6

Your Claude Opus 4.8 advisor is on that list, which accounts for the error. Resending won't clear it, since a 400 isn't retryable. The advisor tool's `model` has to move off those five models for as long as Claude Sonnet 5.5 is the executor.